Revenue, EBITDA, cash balance, debt outstanding, capex and working capital are the six key financials to be pulled from a portfolio company's package, which may arrive as a CSV, a PDF or an Excel workbook. After extracting them, Claude is instructed to work out which reporting period the package covers and to set it beside both the prior period and the budget or plan. These instructions form the ingestion step of portfolio-monitoring, a skill in anthropics/financial-services.